**Tools in version 2 of the MCP Python SDK**

A tool in version 2 of the MCP (Model Context Protocol) Python SDK is a Python function, and the error messages for that tool are written inside the function. The `book_room` tool below, from a meeting-room booking server, shows the layout: the function body sends the booking and also holds the text that Claude receives on failure.

```python
from mcp.server.mcpserver.exceptions import ToolError

@mcp.tool()
async def book_room(room_id: int, day: date, hour: int) -> dict[str, Any]:
    response = ...  # send the booking to the booking API
    if response.status_code == 404:  # no room has this ID
        raise ToolError(
            f"No room has the ID {room_id}. "
            "Call find_available_rooms to look up the room's ID."
        )
    ...
```